**Will another session see a memory change within 15 seconds?**

*The sync interval defaults to 15 seconds, so I take it a background timer pushes memory updates between my self-hosted Managed Agents sessions every 15 seconds?*

There is no timer. A self-hosted Claude Managed Agents (beta) worker looks at the interval after each call to a tool that runs in your sandbox, and syncs if enough time has passed since the last sync. `bash`, `read` and custom tools all qualify, even when the call has nothing to do with memory.

For a change to travel from one running session to another, both sessions must sync. You therefore can't count on any fixed delay.